**Verifying the routing after setup**

Once the environment variables for Claude Platform on AWS (Anthropic's API with AWS authentication) are exported, two places in Claude Code confirm that they took effect. The first sign comes at launch with `claude`: the words `Claude Platform on AWS` in the startup banner mean the provider is in use. For the `Workspace ID`, the `AWS region`, an `API provider` line naming `Claude Platform on AWS`, and, when the URL was overridden, the `Claude Platform on AWS base URL`, run `/status`.